Prompt caching on the Claude API suits repeated content: system instructions and prompts, large context documents, tool definitions and conversation history. Tokens read from the cache do not count toward the default input tokens per minute (ITPM) limit, so throughput grows while the limits stay unchanged. At an 80 percent cache hit rate, a 2,000,000 ITPM limit could handle 10,000,000 total input tokens per minute, 2M uncached plus 8M cached. The cached portion is billed at the cache read rate, a fraction of the base input price.